`CLAUDE_CODE_GOAL_CHECKIN_MINUTES` controls how long background work can keep a Claude Code `/goal` waiting before the first check-in, the point where Claude is asked to review running tasks. Claude Code uses the value in place of the 30-minute default and scales the later intervals with it, so they still double up to four times the first. A value of `0` disables check-ins, and it also disables the automatic retries a goal makes after failures such as an overloaded server. Check-ins require Claude Code v2.1.234 or later.